**Repo is mounted in my Claude Managed Agents sandbox. Does that cover pull requests too?**

Pull requests go through a different route. GitHub access in Claude Managed Agents has two parts. The first is the one you have: repositories mounted in the sandbox, where the session's tools and code run. The second is the GitHub MCP server, which is the part for pull requests.

A session that has to fix a bug in your code and then put the fix up for review uses both. The agent works on the files in the mounted repository, and it handles the pull request through the GitHub MCP server.